The ID of a Terraform-managed Claude skill's newest version is available as `latest_version_id`, and the time its latest version was last updated as `updated_at`. Where the skill comes from is reported by the top-level `source` attribute, whose value is `custom` when Terraform manages the skill. None of these can be set in a configuration. Together with `id`, `created_at`, `source_sha256` and `type`, they make up the read-only attributes of the `anthropic_beta_skill` resource in the Anthropic Terraform provider.